**Where do things like amending a published commit or changing shared infrastructure fall when listing actions Claude Opus 4.6 should confirm?**

They belong to two of three groups in a sample safety prompt for Claude Opus 4.6, a model that without guidance might take risky actions unprompted by any confirmation step:

```text
Examples of actions that warrant confirmation:
- Destructive operations: deleting files or branches, dropping database tables, rm -rf
- Hard to reverse operations: git push --force, git reset --hard, amending published commits
- Operations visible to others: pushing code, commenting on PRs/issues, sending
messages, modifying shared infrastructure
```

Amending a published commit counts as hard to reverse, next to force pushes and hard resets. Modifying shared infrastructure counts as visible to others. The remaining group, destructive operations, covers deletions and dropped tables.